Coefficient SuperAgent is a plugin listed in the Claude marketplace, where its listing calls it "the data agent built for everyone." Its job is to answer questions about a company's business data. Pipeline, revenue and customers are the subjects the listing names as examples. The answers come from the systems that the company already uses, according to the same listing.